**The SEP-1730 implementation plan**

The implementation plan in SEP-1730, the Model Context Protocol (MCP) SDK tiering proposal created 2025-10-29, listed five steps. Finalizing the simplified conformance test suite was scheduled for Nov 4, 2025. SDK maintainers were to self-assess and apply for tiers by the Nov 14, 2025 milestone. Initial tier assignments were planned before the November spec release. The last two steps, implementing full compliance tests and implementing automatic issue tracking analysis for SDKs, appeared with no dates attached.